**What does the response from listing project attachments look like, and can I count on the order?**

The List project attachments endpoint of the Claude Compliance API (`GET /v1/compliance/apps/projects/{project_id}/attachments`) returns three top-level fields:

- `data` is an array of attachments, each either a `ProjectFile` (a binary file) or a `ProjectDoc` (a plain text document).
- `has_more` is a boolean that says whether more records exist beyond this result set.
- `next_page` is a string or null, and you pass it as `page` to fetch the next page.

The order is defined. Items in `data` are sorted chronologically by `created_at`, and when two attachments share a timestamp, the tie is broken by `id`.